**Can someone show me, with numbers, how RAG picks one chunk over another?**

Claude Academy's example of retrieval-augmented generation (RAG) stores two chunks, one on medical research and one on software engineering. A user asks: "I'm curious about the company. In particular, what did the software engineering dept do this year?"

The question is embedded and compared with each stored embedding using cosine similarity, a score from -1 to 1 in which values near 1 mean very similar. Against the software engineering chunk, the score is 0.983. Against the medical research chunk, it is only 0.398. The vector database returns the software engineering chunk as the most similar, and that text goes into the prompt for Claude. The embeddings in this example come from an imaginary model that outputs two numbers.